To learn a legal team's real positions and house style, the AI Governance Plugin in Anthropic's claude-for-legal repository asks questions first and reads the team's seed documents second. The questions cover whether the user builds AI, deploys it or does both, which regulations really apply, where the red lines on use cases lie, and how a good impact assessment looks in that organization. This first-run step of `ai-governance-legal` is the cold-start interview, started with:

```
/ai-governance-legal:cold-start-interview
```